**I maintain our dependency inventory. What status and dates should I enter for Claude Opus 5?**

Enter the status as Active (legacy). Claude Opus 5 (`claude-opus-5` on the Claude API) was released on July 24, 2026, and it remains available today. For the end-of-life column, write "not sooner than July 24, 2027." That wording matters: July 24, 2027 is the earliest date on which retirement can happen, so don't record it as a scheduled shutdown. It is also worth noting the successor in your inventory. Claude Opus 5.6 is the current Opus model, and Anthropic suggests that Claude Opus 5 users consider migrating to it.